Every entity controller can run an identical intercompany reconciliation, sorting differences into the same buckets and writing memos in one format, when they all use a skill that holds the team's match logic, FX (foreign exchange) policy and journal entry template. In Claude Cowork, a user achieves this by sharing a customized version of the Finance plugin's `/journal-entry` skill with teammates.